Meera coordinates a product launch, and her teammates keep asking where a decision was discussed in Zoom Team Chat. She wants them to be able to ask a bot to dig up old messages.

The Zoom plugin for Claude, in the anthropics/knowledge-work-plugins GitHub repository, covers this in its use case "AI-Powered Team Chat Bot with LLM Integration". One of its skill-chaining examples, in which several of the plugin's skills handle one request in turn, is a chat history search. A user types a command such as:

```
/bot find messages about project alpha
```

Three steps follow. The zoom-team-chat skill, the primary one for chatbot functionality, receives the search query. The zoom-rest-api skill then searches chat messages. Finally zoom-team-chat displays the results with links, so Meera's teammates get their answer back in the chat where they asked.